**Stopping a work item mid-session: what reaches the store?**

*Experienced with the cloud side, newer to self-hosting. If I stop a session's work item while the agent is partway through adding, editing, and removing memories, which of those three are preserved?*

Additions and edits are. When you stop the work item, or stop the worker gracefully during a self-hosted Claude Managed Agents (beta) session, the worker still uploads new and changed memory files, and it removes the store directories. Removals are the exception: the worker sends no deletions on this path. A memory whose file the agent deleted locally remains in the memory store, unless an earlier sync had already deleted it there. Killing the worker is different again, since no teardown runs and unsynced edits are lost.